A chat widget for a hardware store streams replies from Claude Haiku 5.5. Its developer set up the SDK to retry declined requests on a second model, then noticed that some cut-off replies get a second attempt while others simply end.

This matches how client-side fallback behaves on Claude Haiku 5.5. Client-side fallback is the retry that the SDK performs on another model after a refusal, adding that model's events to the open stream. With Claude Haiku 5.5, it retries only some of the refusals that occur in a stream, and the client-side fallback reference lists which ones for each SDK. The developer should read the entry for the SDK in use and keep a handler for the rest: check for `stop_reason` `"refusal"` when the stream ends, replace the partial text with a message, and drop the declined turn. Server-side fallback can't fill the gap, because Claude Haiku 5.5 doesn't have it.